Rashid exported `GITLAB_TOKEN` and expected Claude Code to show his merge request's state in the footer. Nothing appeared, even after he installed the GitLab command-line tool in another terminal window.

Claude Code's GitLab merge request badge, shown as `MR !N`, has three requirements:

- Claude Code v2.1.234 or later
- A repository remote that points at gitlab.com or a self-managed GitLab instance
- The `glab` CLI on `PATH`, authenticated with `glab auth login`

An exported token alone gives no badge, because Claude Code ignores `glab`'s token environment variables, such as `GITLAB_TOKEN`, when it checks status. Claude Code also looks for `glab` and for its login only once per session, so Rashid's running session missed the install. He logs in and then restarts Claude Code:

```bash
glab auth login
```